One call from a library's catalog-tagging service failed overnight, and the developer's draft support ticket says only "around 2 a.m., something broke." A timestamp gives the people investigating very little to search on.

Claude in Microsoft Foundry puts request identifiers in its HTTP response headers for debugging and tracing. Two of them belong in the ticket:

- `request-id`
- `apim-request-id`, where APIM stands for Azure API Management

A support request should include both values, because together they help teams locate and investigate the call across Anthropic's systems and Azure's. The practical change for the tagging service is to record these two headers from each Foundry response in its own logs. The next time a call misbehaves, the developer can copy both identifiers straight into the ticket.